**Can one config struct hold both the web fetch and web search settings for a Go Managed Agents toolset?**

No, each tool gets its own entry. The toolset's `Configs` slice holds values of `anthropic.BetaManagedAgentsAgentToolConfigParamsUnion`, and that union has a separate variant per web tool: `OfWebFetch` with its own params type and `OfWebSearch` with another. To turn both off, add two elements:

```go
Configs: []anthropic.BetaManagedAgentsAgentToolConfigParamsUnion{
    {OfWebFetch: &anthropic.BetaManagedAgentsWebFetchToolConfigParams{Enabled: anthropic.Bool(false)}},
    {OfWebSearch: &anthropic.BetaManagedAgentsWebSearchToolConfigParams{Enabled: anthropic.Bool(false)}},
},
```

Both variants take pointers, and `Enabled` is wrapped with `anthropic.Bool`. Change a value to `true` only for an agent whose described job needs the web; general-purpose and open-ended agents keep both off.